# How to add an "always allow" choice in the Python Claude Agent SDK

The `can_use_tool` callback of the Claude Agent SDK can approve a tool call and also stop the user from being asked again about the same kind of call. The code on this page needs `claude-agent-sdk` 0.1.80 or later.

1. Offer three answers in your prompt UI: once, always and no. The `ask_user` function below stands in for that UI.
2. Read `context.suggestions`. The third callback argument, `context`, carries these ready-made `PermissionUpdate` entries, which are proposed permission updates that avoid re-prompting.
3. Keep the entries whose `destination` is `"localSettings"`. Applying such an entry writes the rule to `.claude/settings.local.json`, and later sessions skip the prompt for calls that match it.
4. Return the entries in `updated_permissions` on the allow result. Echoing a suggestion back is what applies it. The TypeScript field is named `updatedPermissions`.

```python
from claude_agent_sdk.types import PermissionResultAllow, PermissionResultDeny


async def can_use_tool(tool_name, input_data, context):
    choice = await ask_user(f"Allow {tool_name}?", ["once", "always", "no"])

    if choice == "always":
        persist = [
            s for s in context.suggestions if s.destination == "localSettings"
        ]
        return PermissionResultAllow(
            updated_input=input_data, updated_permissions=persist
        )
    if choice == "once":
        return PermissionResultAllow(updated_input=input_data)
    return PermissionResultDeny(message="User declined")
```

One difference from TypeScript matters when porting code between the two languages. In TypeScript, the callback's options can carry `suppressAlwaysAllowRule: true`, a hint that the application should leave the always-allow choice out for that request. The hint needs Agent SDK v0.3.268 or later. Python's `context` doesn't carry it, so a Python callback has no such field to check.